**Q: Which skills come with Claude's Dart and Flutter plugin?**

The Dart and Flutter plugin for Claude includes these skills:

- dart-add-unit-test writes and organizes unit tests with `package:test`.
- dart-build-cli-app covers patterns and structure for Dart command-line interface applications.
- dart-collect-coverage collects coverage and creates an LCOV report.
- dart-fix-runtime-errors finds a failing line from an active stack trace, applies a fix and verifies it.
- dart-generate-test-mocks generates mock objects with `package:mockito` and `build_runner`.
- dart-migrate-to-checks-package replaces `package:matcher` functions such as `expect` with `package:checks` equivalents.

Alongside these skills, the plugin installs the Dart MCP Server, which runs on the user's own computer.